The Workspace Limited Developer role, like Workspace Developer and Workspace Admin, permits creating two kinds of Claude Developer API key in its workspace: a personal key scoped to that workspace, and a legacy workspace key. Organization admins qualify everywhere, since they have the Workspace Admin role in every workspace. One further group can create the workspace-scoped personal key, namely organization developers who are members of that workspace.